A wedding caterer fears that text added to a flat order form will land on top of the printed word "Address" or spill out of its space. The visual analysis step in FORMS.md, part of the pdf skill in the research-agent demo of anthropics/claude-agent-sdk-demos, addresses both for PDFs without fillable fields. For each field where text is entered, Claude determines two bounding boxes, or rectangles on the page image: one for the label and one for the entry area. FORMS.md states that the two "MUST NOT INTERSECT." The entry box includes only the area where data should be entered, which is usually immediately to the side of, above or below the label. It must also be tall and wide enough to contain its text.